A good AI pilot in a life sciences organization should do two things at once, producing quick wins and building the organization's capability. Reaching both depends on picking projects with care, demonstrating potential across functions, and drawing rigorous lessons from each experiment. This advice comes from Anthropic, which sets it out under the heading "Launch a pilot," the second step of its Enterprise AI Transformation Guide for Life Sciences.